**Do I need the full plugin prefix when passing a plugin's subagent to `claude --agent`?**

Not always. For a subagent provided by a plugin, Claude Code can find it from the agent name alone when you start a session as that agent:

```bash
claude --agent security-reviewer
```

The scoped name, which has the plugin name in front, is for disambiguation. Pass it when several plugins provide agents that share a name:

```bash
claude --agent my-plugin:security-reviewer
```

If the plugin keeps the agent in a subfolder of its `agents/` directory, the scoped name has to include that subfolder:

```bash
claude --agent my-plugin:review:security
```